**`list_tabs` and its siblings return one block**

`list_tabs` answers a successful call with exactly one `browser_state` block, the content block in which an application reports tab state such as titles and URLs. No text or image may accompany it. The rule is identical for `new_tab`, `switch_tab` and `close_tab`, the remaining tab-management members of Claude's browser use tool (`browser_toolset_20260801`). All other members, `navigate` and `key` among them, return text or an image and may add a `browser_state` block next to it.